A veterinary researcher has downloaded a zip file meant to help Claude guide her through choosing a study topic. She opens Claude.ai to upload it and cannot find anywhere to put it: there is no Add option in sight.

The file is the Scientific Problem Selection skill, which individual users normally upload by opening skills in Claude and selecting Add. When skills or Add doesn't appear, the setting to check is code execution. She should search Settings for "Code execution" and make sure it is on. If her account belongs to a Team or Enterprise plan, the right move is to contact her team admin. Once Add is visible, she selects it, chooses the upload option, and selects the scientific-problem-selection zip file.